An IT support technician at a logistics company keeps a queue of tickets that say things like "please change what kind of Claude access this person has." He forwards each one to the chief operating officer, who owns the Claude Enterprise account, and the tickets wait for days.

Most of that forwarding is unnecessary if the technician is an Admin. On Claude Enterprise plans, Admins and above can reassign members' seat types in Organization settings > Members. A seat is the paid place in the plan that gets assigned to one named person.

Buying is a different permission. If a ticket needs additional seats, it still goes to an Owner, the Primary Owner, or a member whose custom role has the Billing permission set to "Can manage."